Forgetting to set `Model` in an Anthropic Go SDK request means the field is missing from what the Claude API receives; it is not sent as an empty string. `Model` is a string enum, and string enums are dropped at their zero value even where the field is required. Maps, slices and structs behave the same way, with `time.Time` as the exception among structs. What causes the omission is the `omitzero` struct tag on each of these fields, and it applies to both body and query fields.